Users signing in with Claude through a NextAuth.js v4 app receive ES256-signed ID tokens unless the app has been switched to RS256 in the Claude Console. If NextAuth.js expects RS256 and rejects them, the fix is a library setting and needs no Console change. Sign in with Claude is a beta feature. For version 4 of NextAuth.js, the provider has a `client` option, and the value `ES256` goes there under the key `id_token_signed_response_alg`.